The Claude model that a screenwriting-feedback startup tested and liked turns out to be missing from the set that runs on Azure's own infrastructure. The startup still wants to reach Claude through its Azure account.

Claude in Microsoft Foundry has a second hosting option for this case, Hosted on Anthropic, where the Anthropic-operated service runs on Anthropic infrastructure. It carries all Claude models available on Microsoft Foundry. It is recommended for workloads that need a model hosted only on Anthropic, or a feature available only when hosted on Anthropic. The developer selects it when configuring the deployment.

The trade-off is the deployment type. Hosted on Anthropic offers Global Standard only, so a US Data Zone Standard deployment is not possible with it. That type requires Hosted on Azure and one of the models hosted there.